Loopback with a proxy under the experimental MXC backend of the Anthropic Sandbox Runtime (srt) is, in the words of its README, "closed by measurement, not by promise." MXC 1.0 refuses a host proxy unless `ingress.default` is `allow`, and one without an app identity also needs host loopback allowed. On Windows 11 25H2 (build 26200.9711), that request still admitted no inbound connection, from loopback or the LAN, and blocked outbound connections to loopback ports other than the proxy's. MXC documents no guarantee of either result.